**Q: My client talks to a mix of new and old MCP servers. Some `tools/list` results have a `resultType` field and some don't. Should I reject the ones without it?**

Don't reject results from older servers for that reason. In the Model Context Protocol (MCP), `resultType` on a `ListToolsResult` (the result of `tools/list`) indicates the type of the result, which lets the client determine how to parse the object.

Two rules apply. Servers implementing protocol version 2026-07-28 MUST include `resultType`. For backward compatibility, when a client receives a result from a server implementing an earlier protocol version, which does not include the field, the client MUST treat the absent field as `"complete"`. So your client fills in `"complete"` for those older servers, while a 2026-07-28 server has no permission to omit it.